Cost tiers drive the design of a genealogy research service: free users chat with `claude-haiku-5-5`, and subscribers get `claude-opus-5-6`. The team wants long family-history sessions condensed on both tiers with one code path.

On-demand compaction, a beta Claude API feature (header `compact-2026-09-04`) that returns a summary when the application asks for one, covers both models. The supported list by family is:

- Opus: `claude-opus-5-6`, `claude-opus-5-5`, `claude-opus-5`, `claude-opus-4-8`, `claude-opus-4-7`, `claude-opus-4-6`
- Sonnet: `claude-sonnet-5-6`, `claude-sonnet-5-5`, `claude-sonnet-5`, `claude-sonnet-4-6`
- Haiku: `claude-haiku-5-5`
- Fable: `claude-fable-5-2`, `claude-fable-5-1`, `claude-fable-5`
- Mythos: `claude-mythos-5-2`, `claude-mythos-5-1`, `claude-mythos-5`, `claude-mythos-preview`

Before adding another tier, the team can call the Models API with the beta header and read that model's `capabilities.compaction`.